**I entered the wrong Snowflake host in Claude Tag. How do I fix it? I can't find "Allowed websites" anywhere now.**

The setting goes by a different name when you edit it: **Allowed hosts**. To change it as an admin:

1. Go to **Organization settings > Claude Tag > Claude's connectors**.
2. Click **Snowflake**.
3. In the **Access from** table, open the menu on the credential's row.
4. Click **Edit**.
5. In the **Edit connection** dialog, change the value under **Allowed hosts**.
6. Click **Save**.

**Allowed hosts** in this dialog is the same setting that the original connect form called **Allowed websites**. Use your account's specific host, for example `yourorg-youraccount.snowflakecomputing.com`.